A university's central IT group lets every department publish plugins into one shared collection. A capacity script lists what is there, counts 960, and reports room for 40 more.

That figure may be too generous. In Claude Enterprise, a plugin marketplace holds at most 1,000 plugins, and the total includes plugins that the Plugins API does not list. A count built from `GET /v1/organizations/plugins`, filtered by the marketplace's ID, can therefore fall short of the number that the limit uses. The script should present its result as the most room there could be.

The limit is one of the upload requirements, so an upload refused for breaking it returns `400` without an `error_code` and stores nothing. The cap applies to each marketplace, and Anthropic can raise it. The Plugins API is not available to Claude Platform (Claude Console) organizations or to organizations with HIPAA readiness enabled.